**Carbone Skill: coverage beyond basic tags**

The Carbone Skill is the official reference plugin in the Claude marketplace for Carbone, a declarative templating language, and its scope extends past the basic tags. It covers four further parts of the language: loops, conditions, formatters and aggregators. Its listing then adds a group of features that it labels advanced, giving dynamic images, barcodes and digital signatures as the examples.